A weather-themed mobile game generates quest text through Claude Models on Google Cloud (Google managed). The studio points a test project at `claude-opus-5-6` and every call is refused with a 403, which the developer first blames on a bad service credential.

Data retention is the thing to check. Claude Opus 5.6 requires 30-day data retention unless the organization is eligible for zero data retention (ZDR) with it, and that requirement extends to cloud platforms, where retention might need to be turned on. On the Google managed offering, requests return a 403 error until data sharing is turned on. Projects approved to use the model with ZDR are exempt.

Unless its project has that approval, the studio needs to turn on data sharing. On the Claude API, an unmet retention requirement returns a 400 error instead.